During a marketing campaign, Aiko's product-description generator began failing partway through each batch. Her error handler logged only the words "request failed," so she could not tell whether she was sending too many calls, too much text, or asking for too much back.

The Claude API already reports the answer. Its rate limits cover requests per minute (RPM), input tokens per minute (ITPM) and output tokens per minute (OTPM). When any single one of them is exceeded, the API returns a 429 error, and that error describes which rate limit was exceeded.

Aiko should change her handler to log the full description from any 429 response rather than a generic message. If it names RPM, she knows to send fewer calls each minute. If it names ITPM or OTPM, the volume of input or output tokens is what she needs to bring down.